Suppose a subagent named reviewer is working in the background of your current Claude Code session, and you want to see how it is doing. Subagents are workers that Claude delegates side tasks to within a session. Because this one has a name, its first letter is enough to look it up. Enter the at sign and then that letter to see its status:

```
@r
```